**Troubleshooting: `Could not find merge-base` in Claude Code ultrareview**

**Symptom.** You ran `/code-review ultra` or `claude ultrareview`, and Claude Code stopped before starting the cloud session:

```text
Could not find merge-base with main. Pass the base branch explicitly (e.g. `/code-review ultra develop`) or make sure you're in a git repo with a main branch.
```

**Cause.** Ultrareview, Claude Code's cloud review, examines the diff between your branch and a base branch. The two must have a commit in common, and `git merge-base` found none.

**Read the hint.** The text after the first sentence changes with what Claude Code observed.

| Situation | What happened | Hint |
| :- | :- | :- |
| No base branch passed | Claude Code compared against the repository's default branch | Pass the base explicitly, such as `/code-review ultra develop` |
| Base passed, already in your clone | No shared commit was found | ``Make sure <branch> exists locally or on origin (try `git fetch origin <branch>`)`` |
| Base passed, not in your clone | Claude Code fetched it from origin before comparing | `<branch> was fetched from origin but shares no history with HEAD`, followed by advice to pass your real base |

The last row has a variant. When Claude Code can't tell whether the clone is shallow (missing part of its history), it suggests `git fetch --unshallow origin` instead.

**Fix.** Choose by cause:

* When a different branch is your real base, name it: `/code-review ultra <branch>`.
* When the clone might lack full history, run `git fetch --unshallow origin` and rerun the review.